Fifteen seconds with no recognized speech, or hitting the 2-minute limit, makes voice dictation in Claude Code's VS Code extension end on its own. From version 2.1.307 the user is told the reason for the stop and assured that what has been dictated up to then is retained. That message appears as a notice on the microphone button.